In the reconciliation script for a car-parts catalog search tool, a developer has added a variable for a "discounted unit price" after the company negotiated 20 percent off. The script's totals now come out lower than the real bill.

The discount is being counted twice. On Claude Platform on AWS and Claude in Microsoft Foundry, usage is invoiced in Claude Consumption Units (CCUs), and the CCU price is fixed at $0.01 USD. A negotiated discount applies earlier, at the token-to-CCU conversion, and appears as fewer CCUs metered.

Suppose token usage rates at $1,000 under standard prices. Without a discount, that is 100,000 CCU. With 20 percent off, Anthropic converts $800 and meters 80,000 CCU, each still priced at $0.01 USD. The fix is to drop the variable and multiply the metered quantity by $0.01.